**I haven't captured any traffic yet. Can `prefix_diff.py` do anything with only my source code?**

Yes, it has a mode that reads a repository:

```text
python3 shared/preserved-thinking-migration/prefix_diff.py --scan path/to/repo
```

It hunts for code that may edit content already sent, which matters on Claude API models with preserved thinking (Claude Fable 5.1, for example), where such edits invalidate later `thinking` blocks. Output is `file:line` leads grouped by cause, including slicing of the messages array, tool lists mutated after session start, the opening message rebuilt from state, trimmed tool results, media caps and URL re-signing. These are regex matches rather than findings. Read each one, then confirm it with the script's pair diff of consecutive requests or with the API's response before reporting it, so you will still want captures.